Adobe CX Enterprise Coworker, a plugin in the Claude marketplace, provides nine tools, which its listing names in this order:

```
ask_aep_agent
core_set_sandbox
core_set_dataview
core_set_sub_org
core_switch_org
core_list_sandboxes
core_list_dataviews
core_list_orgs
core_list_sub_orgs
```

Eight of the nine names begin with the prefix `core_`, and `ask_aep_agent` is the only one that does not. The listing gives the tool names without descriptions.